# Briefing: the gateway client certificate in openshell-policy

**Setting.** The openshell-policy reference in anthropics/claude-quickstarts runs Claude Managed Agents tools in NVIDIA OpenShell sandboxes. The OpenShell gateway on the sandbox host manages sandbox lifecycle, policies, the proposal inbox, hot reload of network rules and a buffered log stream per sandbox. Inside each sandbox's setup, a supervisor enforces policy outside the agent's process and reports every network decision to the gateway as an OCSF event.

**What the certificate allows.** Its holder can approve rules, create sandboxes and read sandbox logs. The reviewer service, the audit collector and the dispatcher (through the `openshell` CLI) hold it. `make pki` writes it under `state/openshell/pki`, readable by its owner only, and it never reaches a workload container, where the agent runs.

**What limits it.** The dispatcher hook writes a new sandbox's starting policy only after `agentpolicy prepare` proves it inside the ceiling, the signed file giving the most access a kind of agent may hold. It runs `agentpolicy verify-sandbox` on the policy the gateway reports just after creation and at every reuse or restart, replacing a reused sandbox that has stopped fitting. `openshell-prover` makes each containment decision. Until a session's next `verify-sandbox`, whoever holds the certificate has the last word on that sandbox's policy.

**Known gap.** With `stack/openshell`, every sandbox's supervisor container holds the certificate as well, because `make pki` makes a single client certificate and `gateway.toml` names it as the Docker driver's `guest_tls_cert`. The supervisor ends TLS and parses the agent's traffic, so a bug there would hand the certificate to the agent.

**Proposed fix.** The reference's ARCHITECTURE.md says a second certificate for supervisors, with a subject the gateway maps to no user, would close the gap. Which subject that is needs NVIDIA's word, and the document lists it as an open point.